**Files in a Claude Managed Agents session (Ruby SDK)**

A Managed Agents session works with files through resources, which are items attached to the session. Getting a local file in front of an agent takes two steps in Ruby: upload it, then list it as a resource.

The upload goes through `client.beta.files.upload`, which takes a `Pathname` in its `file:` argument, so the script needs `require "pathname"`. The call returns an object whose `id` identifies the uploaded file from then on.

```ruby
require "pathname"

file = client.beta.files.upload(file: Pathname("data.csv"))

session = client.beta.sessions.create(
  agent: agent.id,
  environment_id: environment.id,
  async_tools: {type: "enabled"},
  resources: [
    {type: "file", file_id: file.id, mount_path: "/data.csv"}
  ]
)
```

Each entry in `resources` states its `type` (here `"file"`), the `file_id` from the upload, and the `mount_path` where the file is mounted. The rest of the call names an existing agent and environment and enables async tools.

Creation time is not the only chance to attach a file. When a session is already open, `client.beta.sessions.resources.add` attaches another one:

```ruby
extra = client.beta.files.upload(file: Pathname("notes.csv"))

resource = client.beta.sessions.resources.add(
  session.id,
  type: "file",
  file_id: extra.id
)
puts resource.id # "sesrsc_01ABC..."
```

Two IDs are now in play. `extra.id` names the uploaded file, while `resource.id`, which begins with `sesrsc_`, names the attachment of that file to this session.